**IdP metadata XML field (Claude for Government, SAML)**

The **IdP metadata XML** field is where a Claude for Government tenant administrator supplies the federation metadata document of the agency's identity provider (IdP) when setting up SAML single sign-on. The administrator downloads the XML file from the provider and pastes the whole document into the field. Claude for Government reads the metadata from that pasted text and never fetches it from a URL. The provider must also sign the SAML assertion itself, because a signature on the response alone does not meet the requirement.